A library catalog service runs on Java and builds with Maven. Its maintainer has been calling Claude with hand-assembled HTTP requests and parsing the JSON replies himself, and he would like typed request and response classes in their place.

Anthropic publishes a Java SDK for the Claude API, and a Maven project pulls it in as a single dependency. The group is `com.anthropic`, the artifact is `anthropic-java`, and the version here is `3.24.0`:

```xml
<dependency>
    <groupId>com.anthropic</groupId>
    <artifactId>anthropic-java</artifactId>
    <version>3.24.0</version>
</dependency>
```

After adding it, he can replace the hand-written code with SDK types. `AnthropicClient` and `AnthropicOkHttpClient` come from `com.anthropic.client` and `com.anthropic.client.okhttp`, while the non-beta request and response types such as `MessageCreateParams` and `Message` come from `com.anthropic.models.messages`.